# Worked example: cleaning up files, then sending a Message Batch to the Claude API

A developer has many requests that contain product photos and PDF manuals, and plans to send them as a Message Batch, which is a batch of Message creation requests. She tries one request alone first.

Her call to `POST /v1/messages` returns HTTP 400 with `image_dimensions_too_large`. The longest side of two photos exceeds the image size limit, and `paths` lists both. She scales one so that neither side exceeds `max_side_length_pixels`, removes the other, and retries.

Next she counts tokens for a request holding several manuals, using `POST /v1/messages/count_tokens`. The answer is HTTP 400 with `media_processing_failed`, the code for an image or document that is corrupt, is not the kind of file its block takes, or cannot be rendered. Only one block appears in `paths`. She replaces that PDF and counts again, and a different PDF is now listed. This follows from how token counting works: it stops at the first PDF that fails and lists only that block. She removes the second file and retries.

With the files fixed, she creates the batch and then polls it:

```
POST /v1/messages/batches
GET /v1/messages/batches/{message_batch_id}
```

The `GET` endpoint is idempotent, so she can call it repeatedly to check for completion. To reach the results, she takes the `results_url` field from its response and makes a request to that address.